Two filters narrow the platform choice for anyone pairing Managed Agents with Claude Mythos 5.1 or Claude Mythos 5.2. Five offerings list those models with preserved thinking, the feature that decides whether earlier reasoning stays usable. Amazon Bedrock (bedrock-runtime), Microsoft Foundry (hosted on Anthropic), and Claude Models on Google Cloud (Google managed) list it for the Messages API alone. That leaves Claude Models on Google Cloud (Anthropic managed) and the Claude API.